Where a database credential lives depends on the kind of Claude Managed Agents sandbox, as the README for the MongoDB cookbook's self-hosted sandbox explains. With a cloud sandbox, the README says there is no env-var or vault channel for such a secret, so it stays on the host behind a custom tool. With a container the user builds and runs, the secret can be an ordinary environment variable that stays out of the control plane and the session event history. The cookbook names that user-owned variable `MONGO_URI`.